**How do I allowlist only a few tools from an MCP server?**

*Do I have to turn tools on one at a time, or are they already on?*

They're already on: Claude Managed Agents (beta) enables every tool a Model Context Protocol (MCP) server exposes by default. For an allowlist, flip that default on the `mcp_toolset` by setting `default_config.enabled` to `false`, then enable the tools you want in `configs`:

```json
{
  "type": "mcp_toolset",
  "mcp_server_name": "github",
  "default_config": { "enabled": false },
  "configs": [
    { "name": "get_issue", "enabled": true },
    { "name": "list_issues", "enabled": true }
  ]
}
```

This entry goes in the agent's `tools` array. From the `github` server, only `get_issue` and `list_issues` are enabled.